**We're picking a model for a Managed Agents build on Claude Models on Google Cloud (Anthropic managed). The agent has to keep chatting while long tool calls run. What are our options?**

That capability is called async tools, a beta feature of Claude Managed Agents, and you have 14 models to choose from. The Claude API supports exactly the same set. Grouped by family, they are:

- **Fable:** Claude Fable 5.2, Claude Fable 5.1, Claude Fable 5
- **Mythos:** Claude Mythos 5.2, Claude Mythos 5.1, Claude Mythos 5
- **Opus:** Claude Opus 5.6, Claude Opus 5.5, Claude Opus 5, Claude Opus 4.8
- **Sonnet:** Claude Sonnet 5.6, Claude Sonnet 5.5, Claude Sonnet 5
- **Haiku:** Claude Haiku 5.5

Claude Platform on AWS has its own, shorter list, so don't carry this one over to it.